Amazon Bedrock gives AWS users access to Claude as a partner-operated platform, in contrast to the Anthropic-operated Claude Platform on AWS. Its Claude documentation comes under two titles: Claude in Amazon Bedrock (`bedrock-mantle`) and Claude on Amazon Bedrock (`bedrock-runtime`). Claude Managed Agents is available through Bedrock. Requests there are limited to 20 MB, a platform-specific figure whose current value should be checked in the platform's documentation.